`content_block_start` and `content_block_stop` mark the edges of a content block in the Claude API's raw Server-Sent Events stream, which clients read when using HTTP without an SDK. Both carry the block's `index`. For a text block, the opening event includes a `content_block` object of type `text` whose `text` is an empty string, and the closing event holds only `type` and `index`.

```
event: content_block_start
data: {"type":"content_block_start","index":0,"content_block":{"type":"text","text":""}}

event: content_block_stop
data: {"type":"content_block_stop","index":0}
```